After Claude refactored a billing module in the wrong direction, Aiko stepped her session back to an earlier point in Claude Desktop's Code tab. The chat went back, but the edited files on her laptop stayed as Claude had left them.

The step-back feature is Rewind, and restoring files depends on file snapshots. Claude Desktop v7.37095.0 (2026-11-24) changed local Code sessions to save no file snapshots where `fileCheckpointingEnabled` is `false` in Claude Code's managed settings. Rewind then restores only the conversation.

Aiko's administrator had this entry in the managed settings:

```json
{
  "fileCheckpointingEnabled": false
}
```

While that value is `false`, people in local Code sessions shouldn't count on Rewind to undo file edits, because no snapshots exist to restore from.